A customer success lead wants to know which existing customers look ready to buy more, and which warm accounts deserve attention this week. Those companies are already in her Common Room workspace, so they are `Organization` records. That object type covers companies already in the workspace and adds signal, score, segment, CRM and custom-field filters.

The prospect skill in the Common Room plugin uses `Organization` for three purposes: prioritizing warm accounts, finding expansion candidates, and spotting intent within existing pipeline. Her question depends on signals and scores, which the other type lacks. `ProspectorCompany`, for companies not yet in Common Room, has only firmographic and technographic fields such as industry, size and tech stack, with no signals, scores or activity.